**Auto permission setting in Claude Science**

**Auto** is one of the two values of the permission setting in the Claude Science message box, the control that determines how independently Claude works. Under Auto, Claude keeps working and does not stop to ask you about each step. Automated safety checks run before it takes most actions, which means most but not necessarily all of them. The other value, Manual, makes Claude ask before using new tools or opening new sites.